Lucía is building a mobile app for a cooking school and wants students to join live classes inside it. She created a meeting from her server, got a link back, and passed that link to the embedded meeting component. The join does not work.

She has hit one of the common mixups listed in the REST API runbook of the partner-built Zoom plugin, in Anthropic's knowledge-work-plugins repository. The runbook warns that the REST `join_url` is a browser link, not a Meeting SDK join payload.

The reason is that these are different surfaces. The Zoom REST API creates and manages Zoom resources, while the Meeting SDK and the Video SDK are separate integration surfaces. Lucía can treat `join_url` as a link for a browser, but her embedded join needs to be handled as Meeting SDK work.